**Sample thresholds for age, function and expected survival**

"Age ≥18 years and ≤75 years", "ECOG Performance Status 0-1", "Karnofsky Performance Status ≥70%" and a life expectancy of "≥6 months per investigator judgment" are example wordings for three single inclusion criteria. The age range must come with a reason for its limits. The performance status entry, which measures how well a participant functions, has to identify its scale and cutoff. The life expectancy minimum appears only if applicable. All three are instructions to Claude in Step 2 of the clinical-trial-protocol skill, published in Anthropic's GitHub repository anthropics/healthcare.